**Repeated `jti` values at a Claude Tag gateway**

Seeing the same `jti` on several requests is normal for a gateway you run in front of internal systems for Claude Tag, so don't reject those requests as replays. Claude keeps using a token across a session's requests for roughly five minutes, and stops sooner if your gateway returns 401 for it. Many different tokens may be in use at once when a session is busy. The token in question is the JSON Web Token (JWT) that each request carries in its `Authorization: Bearer` header.